The SSE format carries streamed responses on Claude Platform on AWS, just as it does on the Claude API. Its effect on a migration from Amazon Bedrock depends on the starting integration. `bedrock-mantle` (Claude in Amazon Bedrock) streams with SSE too, so the format is unchanged. `bedrock-runtime` (the InvokeModel and Converse APIs) streams with AWS EventStream, so teams coming from there switch formats.